A cost estimate made for Claude Fable 5.2 in fast mode on the Claude API carries over to Claude Mythos 5.2 at the same token counts. Both charge $16 USD for a million input tokens and $80 USD for a million output tokens. Header handling is simple too, since Messages API requests to `claude-mythos-5-2` get fast mode without sending `fast-mode-2026-02-01`.